**`index` and `delta` in a Claude API text delta event**

`index` and `delta` are the two required top-level fields of a text delta event in Claude API streaming, according to a reference answer in the Claude Cookbook retrieval augmented generation guide (July 2, 2024). The `delta` field is a container: the `type` and `text` values live inside it. Describing `type` and `text` as the event's two required top-level fields is a mistake, because it omits `index` and lifts nested values up a level. The nesting looks like this:

```
index
delta
  type
  text
```